`asyncio.create_task` is how the Claude Cookbook's speculative prompt caching recipe runs cache warming in the background in Python with `AsyncAnthropic`. The task wraps `sample_one_token`, a helper that sends a `max_tokens=1` request. After the user submits, `await cache_task` makes sure warming has finished before the real request goes out. Here `initial_message` is the user message whose large context block carries `"cache_control": {"type": "ephemeral"}`.

```python
import asyncio
from anthropic import AsyncAnthropic

async def sample_one_token(client: AsyncAnthropic, messages: list):
    await client.messages.create(
        messages=messages,
        model="claude-sonnet-5-5",
        system="You are an expert systems programmer helping analyze database internals.",
        max_tokens=1,
    )

client = AsyncAnthropic()
cache_task = asyncio.create_task(sample_one_token(client, [initial_message]))
await asyncio.sleep(3)  # simulated typing
await cache_task
```